**Q: What does my `awsCredentialExport` command have to print for Claude Code on Amazon Bedrock to accept it? Do I need to reshape the AWS CLI's export output?**

The command must output JSON in this format:

```json
{
  "Credentials": {
    "AccessKeyId": "value",
    "SecretAccessKey": "value",
    "SessionToken": "value",
    "Expiration": "2026-01-01T00:00:00Z"
  }
}
```

No reshaping is needed for the AWS CLI case. Claude Code also accepts the flat output of `aws configure export-credentials --format process`, which carries the same keys at the top level instead of nesting them under `Credentials`. In either shape the key names are `AccessKeyId`, `SecretAccessKey`, `SessionToken`, and `Expiration`, and `Expiration` is optional. The command itself goes in the `awsCredentialExport` setting of your Claude Code settings file.